A recipe website's PHP backend decides how to react to failed Claude requests by searching the exception text for keywords. Jonas, who inherited the code, wants something sturdier than string matching.

Upgrading the Anthropic PHP SDK to version 1.5.0 or later gives him that. Released on 2026-11-04, version 1.5.0 added exception classes for HTTP statuses and for API error codes, so Jonas can catch a failure by its class. It also put four methods on `APIStatusException`: `getType()`, `getAPIMessage()`, `getErrorCode()` and `getDetails()`.

```php
try {
    // request to the Claude API
} catch (APIStatusException $e) {
    $type    = $e->getType();
    $message = $e->getAPIMessage();
    $code    = $e->getErrorCode();
    $details = $e->getDetails();
}
```

Error details types and new error type values arrived in the same release, so code that branches on the error type has additional values to consider.